**Sonnet 5.5 and per-turn reminder frequency**

Sonnet 5.5 carries a specific restriction on per-turn reminders, the short instructions an agent harness appends for a single turn. Do not send one after every tool result on this model. The restriction covers any form of reminder in the Claude API, including a turn-scoped `role: "system"` message with `"clear_at": "next_user_message"` (beta `mid-conversation-system-clear-at-2026-08-21`) and a `text` block placed after the `tool_result` blocks in a user message.